Switching a Claude API integration to a newer model is the moment to review its code execution tool version, because continued compatibility of old versions with new models isn't promised. The recommended choice is the most recent version that the integration supports; `code_execution_20260521` is the newest of the three current ones. An integration on the Python-only version is using `code_execution_20250522`, which has a migration route to the latest release.